"Get solution recommendations" is a follow-up step in Claude Academy's workflow improvement planner for Claude.ai, used once the planning template is complete. The user asks Claude to review the responses and cover four things: how Claude can specifically address the stated challenges, which Claude features would be most valuable (Extended Thinking, file creation, MCP connections), a practical step-by-step workflow to implement, and any templates or examples needed. MCP connections let Claude access systems such as Google Drive directly.